**Message threads and long async tool calls (Claude Messages API)**

A message thread, used through the `thread` parameter of the Claude Messages API, is short-lived. With async tools, a tool call can keep running and deliver its outcome afterward as a late result, which is a result sent for an earlier call. A call that runs for minutes can outlast the thread. The request that carries its late result then returns a 404 error. When that would be the fate of most of your late results, send the conversation without `thread`.